**The server-side step for AD FS**

Kwame administers the AD FS server at a regional utility. His desktop colleagues turned on no-click sign-in for an outage-map connector and put the federation address in each device's Local intranet zone. They ask him to finish the part that lives on his server.

Claude Desktop's **Auto-connect** (`oauth.autoConnect`, version 20.10192.0 or later) signs Windows users in to a managed MCP server set to **Bring your own client** using their Windows account. For AD FS to accept that sign-in, Kwame runs this in PowerShell on the AD FS server:

```powershell
Set-AdfsProperties -WIASupportedUserAgents ((Get-AdfsProperties).WIASupportedUserAgents + "Windows NT 10.0")
```

The effect reaches beyond Claude Desktop: the command also lets other browsers on Windows 10 and Windows 11 sign in with the Windows account. Kwame notes that in his change request before running it.